# Cost request versus name lookup: what differs between the two calls

Producing a readable spend report by claude.ai project takes two kinds of call. The Usage and Cost Analytics API supplies the money, grouped by project (beta, for Claude Enterprise organizations with access to project tags), and identifies each project by ID alone. The Claude Enterprise Analytics API supplies the names. One Analytics API key serves both, yet code copied from the first call to the second needs several edits.

| | Cost report | Name lookup |
| --- | --- | --- |
| November 2026 start | `starting_at` = `2026-11-01T00:00:00Z` | `starting_date=2026-11-01` |
| November 2026 end | `ending_at` = `2026-12-01T00:00:00Z` | `ending_date=2026-12-01` |
| Next page | `page` set to `next_page` | `page` set to `next_page` |
| Stop when | `has_more` is `false` | `next_page` is `null` |

**Dates.** The lookup's `ending_date` is exclusive. Sending `2026-11-30` would cut off the last day of November, so the value is the first day of December.

**Paging.** With cURL, the loop is yours to write, and the stopping conditions differ as the table shows. The SDK and the `ant` CLI can fetch all pages of either call.

**Endpoints.** The lookup is split in two, and the start of the project ID tells you which half to call. An ID such as `claude_proj_01KGp4eZNug9ri4kE35RSppq` has the `claude_proj_` prefix and goes to Get Chat Project Usage. An ID with the `chan_` prefix comes from the new projects experience, and Get Project Usage is the endpoint for it. A report containing both prefixes needs both endpoints, each paged to the end with the same date range.